**Q: How can I confirm after a run that each agent really saw the clock? I'm trying the Claude Cookbook multi-agent latency notebook for the first time.**

Read the run's log. In the Python recipe "Multi-agent teams under latency pressure and budgets", the agent loop records what each agent was shown as `[task]`, `[clock]` and `[report]` entries, which you can read back once the run ends. A `[task]` entry holds what the agent was asked, and a `[clock]` entry holds the elapsed-time line stamped before an API call. Entries are stored on the hub, the run's shared state, with the elapsed seconds and the agent's name:

```python
hub.log.append({"seconds": round(clock.elapsed), "agent": name, "text": text})
```

Going through the `[clock]` entries by agent name shows whether every agent received the line.